Voice calls in Zoom Contact Center have their own event numbers in Zoom RTMS. A consumer answers with 8 (`CONSUMER_ANSWERED`) and ends the call with 9 (`CONSUMER_END`). A user or agent answers with 10 (`USER_ANSWERED`) and ends it with 11 (`USER_END`). Hold is 12 (`USER_HOLD`) and resuming is 13 (`USER_UNHOLD`). Monitoring starts, transitions and ends with 14, 15 and 16 (`MONITOR_STARTED`, `MONITOR_TRANSITIONED`, `MONITOR_ENDED`), and a takeover starts with 17 (`TAKEOVER_STARTED`). The Zoom plugin for Claude documents this enum as `RTMS_ZCC_VOICE_EVENT_TYPE`.